A QA tester has a few minutes before a demo of a garden center's new customer chat. She cannot run the full test plan, so she needs a few fast checks that show whether the basics work.

The Contact Center Web 5-Minute Preflight Runbook, in the partner-built Zoom plugin of Anthropic's knowledge-work-plugins repository, has a "Quick Probes" step for Zoom Contact Center integrations. It names three checks. The engagement context and status APIs should return valid values. The start/end flow should work once end-to-end for the target channel. Listener callbacks, the code that runs when an event arrives, should fire on switch and end events without stale state.

Her target channel is chat, so she inspects the context and status values, starts and ends one chat, and watches the callbacks as she switches and ends engagements.